Deleting a chat or session in Claude has a side effect: a stored usage summary that drew on it goes too. That summary is the monthly recap from Claude's Reflect page (Free, Pro, Max and Ultra plans). Its storage also ends when you delete your recaps yourself or delete your account, and a newer recap for the same months can replace or remove it. There is an exception, since a recap can remain in storage longer in some cases.